A defendant who accepts and keeps a benefit conferred by the plaintiff, in circumstances where keeping it unpaid is inequitable, may face a claim whose elements and availability differ significantly from place to place. Certain jurisdictions add the defendant's knowledge of the benefit. Some demand that no adequate legal remedy exist, and some refuse a standalone claim if a valid contract covers the same subject matter. These points form the unjust enrichment / quantum meruit template, based on the Restatement (Third) of Restitution and Unjust Enrichment, in the claim-chart skill of Anthropic's claude-for-legal repository.